Say Anthropic approved three named workspaces in your organization, and you use the Claude Admin API to create a fourth with your Amazon S3 bucket attached for Enterprise Frontier Safeguards (beta). The existing approval doesn't cover it, so the workspace isn't created. Most of the fix runs through your Anthropic account team. An organization with Legacy Zero Data Retention (ZDR) contacts them directly. Any other organization first creates the workspace without a bucket, has the team get it approved, and attaches the bucket last. The error code is `grant_required`.